**Synapse.org plugin for Claude: how many tools, and what are they called?**

Five. The Synapse.org listing in the Claude marketplace names these tools:

```
get_entity
get_entity_annotations
get_entity_provenance
get_entity_children
search_synapse
```

Four of the names begin with `get_entity`: the plain `get_entity`, plus `get_entity_annotations`, `get_entity_provenance` and `get_entity_children`. The fifth, `search_synapse`, is the only one with "search" in its name. Together they make up what the listing describes as "Search and metadata tools for Synapse scientific data," for searching Synapse, navigating project hierarchies, and getting detailed metadata and provenance about datasets.